**Q: A Compliance API project delete returns 403, yet my key has the scope for deleting. Isn't a 403 always a scope problem?**

Not for these calls. On a project in the new projects experience, the Compliance API's project and file deletes can return a 403 that has nothing to do with scope: the delete was refused by organization settings.

This kind of 403 usually carries an error code, so look in `error.details.error_code` first. Because the code is not always present, fall back to the message when it is missing. A scope failure on a delete endpoint shows the key's scopes after `Got:` and the required scope after `Needed:`. Creating a key with the missing scope is the fix for that scope failure.